# The data-context-extractor Skill: A Skill That Writes Skills

Analysts at any company carry knowledge that a schema does not show, such as what a term means locally, how a metric is calculated and which queries people run again and again. The data-context-extractor skill calls this "tribal knowledge". The skill belongs to the Data Analyst plugin in Anthropic's `anthropics/knowledge-work-plugins` GitHub repository, and it describes itself as a meta-skill: it draws this knowledge out of analysts and generates a data analysis skill tailored to their company. Its intended users are data analysts who want Claude to understand their data warehouse, terminology, metric definitions and common query patterns.

Two modes divide the work. Bootstrap Mode builds a new skill from scratch by discovering schemas, asking key questions and generating an initial skill with reference files. Iteration Mode improves a skill that already exists: Claude loads it, asks targeted questions, and appends or updates domain-specific reference files.

Bootstrap Mode has four phases:

1. Database Connection & Discovery
2. Core Questions
3. Generate the Skill
4. Package and Deliver

The third phase produces a folder named `[company]-data-analyst/`. At its top level are `SKILL.md` and a `references/` folder. Inside `references/`, `entities.md` records entity definitions and relationships, `metrics.md` records KPI calculations, and a `tables/` folder holds one file per data domain. A fourth item, `dashboards.json`, catalogs existing dashboards and is optional.